**Q: When I insert a system instruction in the middle of a Messages API conversation, I assume Anthropic saves it somewhere as session state for later calls. Is that how it works?**

No. A mid-conversation system message is a request-shape capability of the Messages API: it is a `role: "system"` entry that travels in your request's `messages` array. It flows through the standard inference path, and nothing is stored server-side once the response has been returned.

In this `messages` array, the last entry is the mid-conversation system message:

```json
[
  {"role": "user", "content": "Summarize the plan."},
  {"role": "assistant", "content": "The plan has three stages."},
  {"role": "user", "content": "Expand on stage two."},
  {"role": "system", "content": "Answer in bullet points from now on."}
]
```

The shape works on models that support the feature, such as Claude Opus 5.6.